**`/workspace` plus the repository name**

The path `/workspace/backend` appears in the Java examples for Claude Managed Agents (beta) as the location of the GitHub repository `org/backend`. In the same way, `org/frontend` goes to `/workspace/frontend`, and `org/repo` goes to `/workspace/repo`. The organization part of the name is dropped, and the repository name becomes a directory under `/workspace`. The setting that holds this location is `mountPath`, written explicitly for each repository on `BetaManagedAgentsGitHubRepositoryResourceParams.builder()`.

```java
BetaManagedAgentsGitHubRepositoryResourceParams.builder()
    .url("https://github.com/org/backend")
    .mountPath("/workspace/backend")
    .authorizationToken("ghp_your_github_token")
    .build()
```